The mods API is the interface through which a Claude Code mod reaches files, processes, and the network. A mod is a plugin that runs code inside Claude Code, and in its code the API is written `$`, as in `$.fs.read` or `$.http.fetch`. The `claude plugin validate` command lists the API methods a mod calls, and Claude Code refuses to load a mod that uses the mods API in a way this command can't read.